**Q: If the routing and the geometry estimate disagree a lot, I'd expect quote-build to tell me why and not only show a percentage. Does it?**

A: It does. The quote-build skill in Claude for Manufacturing requires every flagged variance in machine hours to name its drivers, meaning what actually differs between the two numbers. Its examples of drivers are a tool-change allowance, a feed calculated at nominal diameter, a finish pass that one estimate includes and the other lacks, a revision change, and a backflushed standard (a routing standard that may have been posted under a work order number as if it were actual hours). A variance is flagged when it exceeds the plant's threshold, or the labelled 15% default, and the drivers have their own column on the internal sheet.